Incident response, security operations, malware reverse-engineering and vulnerability analysis are the examples of defensive work that Anthropic names for one level of its Cyber Verification Program. A security team whose work is of this defensive kind can apply for that level, which Anthropic introduced as one of three tiers on October 6, 2026. Its name is Defense Access.